**What's the exact payload to stop Claude from thinking, and where does it work?**

Send the `"disabled"` type in your Messages API request, with no other fields inside `thinking`:

```json
{"thinking": {"type": "disabled"}}
```

Claude Sonnet 5, Opus 4.8, Opus 4.7, Opus 4.6, Sonnet 4.6, Opus 4.5, and Haiku 4.5 accept it and turn thinking off.

Two more models accept it with a condition tied to effort, the `output_config.effort` setting that controls how much work goes into the whole response. On Claude Haiku 5.5 and Claude Opus 5, `"disabled"` works at `low`, `medium`, and `high` effort, and the request fails with a 400 error at `xhigh` or `max`. Some models, such as Claude Opus 5.5 and Claude Fable 5.2, reject `"disabled"` with a 400 error altogether.